**Bug or expected? My logs show `wait` calls with no `text` block ahead of them, and I was using that text as the status line in my app.**

Expected. With async tools on the Claude API, where the wait tool (type `wait_20261101`) lets Claude wait for a slow custom tool's result, the text that Claude writes before a `wait` call doesn't always reach you as a `text` block. A response can bring you the `tool_use` block for `wait` without one.

A status line that depends on that block will therefore sometimes be empty. Write your handler so that it copes with a missing `text` block and still answers the wait call with a `tool_result`.